An organization that prefers to distribute every Claude Desktop release itself in a third-party (3P) deployment can stop the app from fetching updates completely. The block does not expire, so devices get a newer version only when an administrator pushes one. By default the block is off. The managed-configuration key that turns it on is the boolean `disableAutoUpdates` ("Block auto-updates"), supported from version 1.2581.0.